**My FASTQ downloads from ENA keep failing in the bio-research plugin's Nextflow skill. Is there another way to get the reads?**

Yes. The nextflow-development skill, part of the bio-research plugin in the anthropics/knowledge-work-plugins repository, normally downloads FASTQ files from ENA because it is faster than NCBI's SRA. Its GEO/SRA data acquisition reference says that when ENA downloads fail, the data may need to be fetched directly from SRA. That fallback uses SRA tools, which you install from the bioconda channel into a dedicated conda environment:

```bash
conda create -n sra_tools -c bioconda sra-tools
```

The environment is named `sra_tools`, with an underscore, while the package is `sra-tools`, with a hyphen. After it is created, you run the SRA tools `prefetch` and `fasterq-dump` through `conda run -n sra_tools`.